A blank blue picture while the Minecraft bot is underground does not affect the HUD overlay, which keeps working. The cause is a failure to draw anything below y=0, and a patch for it runs as a postinstall step of `npm install`. Anyone with an old `node_modules` should run `(cd bot && node patch-viewer.cjs) && ./setup.sh --restart` and follow it with a hard refresh. The README of Anthropic's Agent Battle workshop traces this known issue to prismarine-viewer issue #250.